The rate limit of the Claude Enterprise Spend Limits API is 60 requests per minute per organization. It is a single limit shared by all eight endpoints: the four for spend limits and the four for spend limit increase requests. No endpoint has an allowance of its own, so reads and writes count against the same total. A request over the limit returns 429 Too Many Requests.